**Troubleshooting: version confusion around MCP Inspector V2**

**Confusion:** You assume that Inspector V2, the redesigned Model Context Protocol (MCP) inspector, already runs on MCP TypeScript SDK V2 because both names end in V2.

**Explanation:** They are separate efforts. Inspector Core, the new shared-code architecture that gives all Inspector front-ends common MCP and protocol interfaces, consumes the TypeScript SDK. The Inspector V2 Working Group (WG) plans to adopt SDK V2 inside Inspector Core once it is available. In the charter adopted on 2026-04-11, that work item was marked Blocked, gated by the TypeScript SDK WG, and adoption requires coordination with the SDK WG.

**Confusion:** You expect the existing Inspector to stay on the `main` branch.

**Explanation:** The group's scope includes deprecating the existing Inspector and moving it from `main` to a `v1.x` maintenance branch. The 2026-04-11 charter gave this migration the status Planning.

**Confusion:** Your question about Inspector seems to overlap with another MCP group, and you cannot tell which one.

**Explanation:** Match the subject to the related group.

| Subject | Related group |
| - | - |
| TypeScript SDK use and SDK V2 adoption | SDK WG |
| Authentication flows when Inspector connects to a protected server | Authorization IG |
| Discovery and metadata surfaces shown to users | Registry WG |
| Client/app ergonomics and inspection workflows | MCP Apps WG |